The Udemy Business plugin for Claude provides five tools. Four of them have names beginning with `search_`, and the fifth begins with `get_`. In the order given on the plugin's page in the Claude plugin marketplace, they are:

```
search_courses
search_learning_paths
search_lectures
search_labs
get_course_curriculum
```

The names refer to courses, learning paths, lectures, labs and a course's curriculum.